**Calling the Claude API as yourself**

An engineer who wants her API requests to run under her own identity and permissions can make a key for that in the Claude Console. Anything built on the key depends on her staying in the organization, because the key ceases to work when she leaves. This key type, introduced on August 27, 2026, is called a personal key.